Tired of seeing a certain tool call denied, Marek wrote a little Claude Code extension that turns the denial into an approval. The call is still denied.

His extension is a mod, and the code he added is a hook, a function Claude Code runs on an event such as `tool.check`. The transcript shows a message from Claude Code's built-in guard containing `(allowModsToOverrideDenyRules)`. It means a hook in his mod tried to loosen or reword the decision that the message names, and that decision stands.

The fix is to have the hook hand back what `await next(e)` gives it, or a stricter decision:

```js
return await next(e)
```

The message appears in both the transcript and the debug log. In a non-interactive `claude -p` run, Marek would find it in the debug log.